**Q: What do I need to switch on in Unreal Editor before Claude Code's Unreal Engine Skills plugin can talk to it?**

Two Unreal Editor plugins and one console command. Check first that both the ModelContextProtocol plugin and the AllToolsets plugin are enabled in Unreal Editor. Next, start the MCP server, where MCP stands for Model Context Protocol, the protocol Unreal Engine Skills uses to control the editor from Claude Code. You do that by running this in the console:

```
ModelContextProtocol.StartServer
```

After the connection is made, you can ask Claude to work on your Unreal project in ordinary language.